**Q: How do I keep a request in my Claude batch on standard capacity rather than priority capacity?**

Use the optional `service_tier` field in that request's `params` when calling the beta Create a Message Batch endpoint, `POST /v1/messages/batches`:

```json
{"service_tier": "standard_only"}
```

Anthropic offers different levels of service for API requests, and `service_tier` decides whether a given request uses priority capacity, if any is available, or standard capacity. The field accepts exactly two values, `"auto"` and `"standard_only"`. Since it sits in `params`, it is set on each request in the batch individually.